Impersonating every agent in a self-hosted Claude Managed Agents deployment takes just one secret when workload authorization grants (beta, signed JWTs exchanged for per-agent OAuth access tokens) are in use. Consider a deployment that lists three authorization servers: if the secret is exposed and only two of them drop it, it still works at the third. That secret is the server's signing key, so its holder belongs among the parties you trust with agents' access.